**Design note: who creates Managed Agents resources in our Ruby service**

*Context.* Our service uses Claude Managed Agents through the Anthropic Ruby SDK. It needs an agent (the stored object holding model, system prompt and tools) and an environment, and it starts sessions against them.

*Decision.* Agents and environments are defined as files under version control and synced with `ant apply`, a command of the `ant` CLI. This is Anthropic's recommended arrangement.

*Division of ownership.* The work splits into two planes:

- The control plane covers creating and updating agents and environments. The CLI owns it.
- The data plane covers running sessions with the stored agent ID. Our Ruby code owns it.

*Why it fits.* An agent is persistent, so one creation serves many sessions. The application only has to hold the ID and hand it to every `client.beta.sessions.create` call. Request handlers never create agents.

*Exception.* Creating resources in code is for cases where provisioning has to be programmatic. An environment is then created like this:

```ruby
environment = client.beta.environments.create(
  name: "my-dev-env",
  config: {
    type: "cloud",
    networking: {type: "limited", allow_package_managers: true, allow_mcp_servers: true}
  }
)
```

The returned `environment.id` looks like `env_...`. An agent made the same way comes from `client.beta.agents.create`. In production that call runs during setup, and the ID it returns is saved for later sessions.